An advisor whose client-notes system never responded during a prep session notices that the suggested next steps say nothing about creating follow-up tasks, and wonders whether something was forgotten. In the estate-and-tax-brief skill, part of Anthropic's Claude for Financial Advisors plugin, that absence is intended. When the skill closes its chat reply with directions to go deeper, it tells Claude: "Only offer what this run can actually deliver."

Two cases are spelled out. A document the estate platform never returned is not an observation to go deeper into. The CRM follow-up tasks from Step 8, the step that writes approved tasks back to the client relationship management system, count as a direction only where a CRM was actually reached. Where it wasn't, they stay off the menu entirely, so the advisor is never offered them and then told they can't happen.